A trust and safety lead wants to see what Anthropic has sent to her company's organizations, starting with the most recent items. Anthropic's beta Compliance API has an endpoint for this, List Review Notices:

```
GET /v1/compliance/review/notices
```

It lists Anthropic's notices to the organizations that the API key can reach. By default the newest notice comes first, so the latest items are at the top of the results.

Organization access is only one of two conditions. A notice has a `case_ids` field that lists cases, and the endpoint returns the notice only if the API key can read every case in that field. If her key can read two of the three cases in a notice's `case_ids`, that notice is not returned. The list therefore depends on the key that makes the request.